**Newer keys in a bootstrap response and older app versions**

A bootstrap response, the JSON configuration that an organization's bootstrap server returns to Claude Desktop, can safely carry keys ahead of a fleet upgrade. Versions of Claude Desktop that predate a key's availability ignore that key in the response. The configuration changelog records when each key became available, and each configuration key in the response schemas has an `x-availableInVersion` annotation naming the first release that reads it.